# Worked example: empty values under a required chat tag

An analyst's organization requires a tag with the key `cost_code` on chats and sessions. She pulls a report from the beta Usage and Cost Analytics API on Claude Platform (header `analytics-usage-cost-2026-08-24`) and finds `null` where chat and session tag values, reported as `tags.claude_apps`, should be.

**First attempt: all rows are `null`.** That pattern calls for checking the setup. She confirms that the tag is allowed on chats and sessions and that her code reads from `claude_apps` using the key as it's stored. The remaining check finds the fault: the request never grouped by `tags.claude_apps[<key>]`. She adds the grouping `tags.claude_apps[cost_code]`.

**Second attempt: values appear, but some cost still has none.** Such rows are expected, and making a tag required doesn't remove them. She lists what they can hold:

- Chats and sessions that had no value for the tag, a group that includes every incognito chat.
- Usage from apps in which members can't set tags.
- Usage in a project that had no value for the tag. A chat that carried a value before it moved into such a project still lands here.
- Usage that happened in a project but has no project recorded.
- Some usage from tagged chats and sessions, where the app didn't send the tag along.
- Part of the cost of each claude.ai Research run, whether or not the chat is tagged.

She reports the remaining cost as a separate line labeled "no tag value".